**Lab exercise: one prompt, two models, two ways to turn thinking off (Python)**

*Goal.* Send the same short classification request through the Messages API to Claude Haiku 5.5 and Claude Sonnet 5.5, with no up-front reasoning from either.

*Background.* Two `thinking.type` values turn thinking off: `"disabled"` and `"between_tools"`. A given model takes one or neither, so the value has to travel with the model ID. With either value, `type` is the only field allowed in `thinking`.

```python
client = anthropic.Anthropic()

prompt = (
    "Classify this support ticket as billing, bug, or feature "
    "request. Reply with the label only: Please add a dark mode."
)

for model_id, off_value in [
    ("claude-haiku-5-5", "disabled"),
    ("claude-sonnet-5-5", "between_tools"),
]:
    response = client.messages.create(
        model=model_id,
        max_tokens=1024,
        thinking={"type": off_value},
        messages=[{"role": "user", "content": prompt}],
    )
    for block in response.content:
        if block.type == "text":
            print(block.text)
```

*Questions and answers.*

1. *Does the Claude Sonnet 5.5 response contain thinking blocks here?* No. The request has no tools, so `"between_tools"` returns only text.
2. *What could change once tools are added?* Claude Sonnet 5.5 still skips up-front thinking, but its progress updates come back as thinking blocks.
3. *Which effort levels work?* Both models accept their value only at `high` effort or lower.
4. *Is the feature limited to the Claude API?* No. It is also stable on Microsoft Foundry, Claude Platform on AWS, Amazon Bedrock (bedrock-runtime included), and Claude Models on Google Cloud, whether Google managed or Anthropic managed.